# A Conversation About Turning On Claude's Web Fetch Tool

**New engineer:** I want our Claude assistant to read links, so I plan to enable the web fetch tool, which retrieves webpages and PDFs by URL. What should I think about first?

**Reviewer:** Think about what else is in the conversation. When Claude processes untrusted input alongside sensitive data, web fetch poses a data exfiltration risk. Use it only in a trusted environment or with non-sensitive data.

**New engineer:** Doesn't the platform stop Claude from making up a URL?

**Reviewer:** It does. An address found only in Claude's own output can't be fetched. The URL has to have appeared earlier in a user message, a client-side tool result, or a previous web search or web fetch result. A second rule blocks a URL that appears to contain a credential, such as an API key or password, unless the system prompt or the text of a user message contains that credential.

**New engineer:** So those rules close the hole?

**Reviewer:** They reduce the risk, and some of it remains. If that concerns you, one option is to disable web fetch entirely. Another is `max_uses`, which limits the number of fetches in a turn.

**New engineer:** Is that limit absolute?

**Reviewer:** No. With Resumable Messages, a beta feature, a turn that you resume with a resumption token can exceed `max_uses`.

**New engineer:** We might build on Managed Agents instead of the Messages API.

**Reviewer:** The default is reversed there. The Messages API needs a `web_fetch` tool added to the request's `tools`. Managed Agents include web fetch in the agent toolset, on by default, without `max_uses`, `citations` or `cache_control`.